**Where should pre-edit copies live?**

*About to let Claude's text editor tool touch production code. I'll save a `.bak` beside each file in the same folder. Any objection?*

Taking the copy is right, but the location needs to change. An application that implements the Claude API's text editor tool (`str_replace_based_edit_tool`) should have a backup system that copies files before Claude is allowed to edit them, especially important or production code. The backup directory should be kept outside the directories that Claude can edit, and a `.bak` file beside the original sits inside one of them.

For example, if the tool may edit `project/`, store copies in a separate directory that your path validation excludes. The tool is client-side and runs in your environment, so building this backup step is your application's job.